**What does `agent.name` show on Claude Code's cost counter?**

*I wrote my own subagent, but its name never appears in `claude_code.cost.usage`. Lots of data points have no `agent.name` at all. What are the rules?*

In Claude Code's OpenTelemetry export, `agent.name` is the type of subagent that issued the API request. Built-in agents are named exactly, and so are agents that come from official-marketplace plugins. Any other user-defined agent name, including yours, is reported as `"custom"`. Setting `OTEL_LOG_TOOL_DETAILS=1` makes the attribute carry the real name.

The blank points are expected too: when a request wasn't issued by a named subagent type, Claude Code leaves the attribute off entirely rather than filling in a placeholder.